# Three plugin-dev Use Cases Compared

The README for plugin-dev, the Plugin Development Toolkit for Claude Code, presents three sample projects. Each combines several of the toolkit's skills, but in a different order. Hooks, used in two of them, are event-driven automation; MCP servers are Model Context Protocol servers that integrate services into a plugin.

| Project | First step | Second step | Third step |
|---|---|---|---|
| Database plugin | plugin-structure provides the layout for a plugin with MCP integration | mcp-integration shows how to configure an stdio MCP server for PostgreSQL | hook-development provides the pattern for a Stop hook that ensures connections close properly |
| Validation plugin | hook-development creates hooks that validate all file writes for security | validate-hook-schema.sh and test-hook.sh test the hooks before deploying | plugin-structure organizes hooks and configuration files |
| External services | mcp-integration, which covers SSE servers, adds an Asana MCP server with OAuth | The mcp-integration tool-usage reference helps use Asana tools in commands | plugin-structure provides patterns for a plugin with commands and MCP |

Only plugin-structure appears in all three. It opens the database project and closes the other two.

The two projects that use mcp-integration differ in server type: PostgreSQL is configured as an stdio server, while the Asana request is handled through the skill's coverage of SSE servers. The external-services project also turns to mcp-integration twice and involves no hooks.

Hooks play different roles in the remaining pair. In the database plugin a single Stop hook is added last, whereas in the validation plugin hooks are the main product, and it is the only project of the three that names utility scripts for testing.